**When `Cmd+N` or `Ctrl+N` doesn't start a Claude Code conversation**

If pressing `Cmd+N` (Mac) or `Ctrl+N` (Windows/Linux) doesn't begin a fresh conversation in the Claude Code extension for VS Code, check two things. The `enableNewConversationShortcut` setting has to be set to `true`, and focus has to be on Claude; the **Focus Input** command moves it from the editor to the prompt box. With both in place, the keystroke runs the New Session command.